**Q: So if we assert dependent claims, `/claim-chart` should produce real rows for them and not just a reminder to do it later, right?**

Right. The `/claim-chart` skill in claude-for-legal's litigation-legal plugin puts it as "Execute, don't gesture." For each asserted dependent patent claim, Claude is told to reference the parent claim and produce actual rows in Step 4 of the patent workflow, covering only the additional limitations. A note saying that dependents "should be charted" is ruled out. Separately, the skill has Claude flag Markush groups, Jepson claims, product-by-process claims and method-step order dependencies, adding a note on their unusual construction rules.